**Case study: five more turns, with and without returning to Claude Opus 5.5**

A chat product sends its traffic to Claude Opus 5.5. In one conversation, Claude Opus 5.5 declines a turn before producing output, and Claude Opus 4.8 answers as the fallback model. The team must decide where the next five turns go.

To compare the options, the team reuses the figures of Anthropic's pricing example for every turn: 20,000 uncached input tokens, counted the same on both models, and a 1,000-token answer. Prices are in USD: $4 per million input tokens on Claude Opus 5.5, and $5 per million input tokens and $25 per million output tokens on Claude Opus 4.8. The Claude Opus 4.8 answer costs $0.10 plus $0.025, or $0.125. A billed refusal adds $0.08 and brings the turn to $0.205, while an unbilled one leaves it at $0.125.

| Routing of five later turns | Cost |
| --- | --- |
| Straight to Claude Opus 4.8 | $0.625 |
| Claude Opus 5.5 first, declined each time, billed | $1.025 |
| Claude Opus 5.5 first, declined each time, not billed | $0.625 |

Staying on the model that answered skips an attempt that is likely to be declined again. Under these assumptions it saves $0.40 when the refusals are billed. The price of that choice is that Claude Opus 5.5 handles none of those turns.

Staying on the fallback model is one of three spend controls for refusals and fallback. The other two are redeeming fallback credit on retries and fixing prompts that ask for the model's reasoning.